A plant IT lead reviewing Claude for Manufacturing finds something that looks inconsistent. The plugin calls timestamp alignment and shift boundaries its highest-risk correctness issues, yet setup finishes even when a data source has no known timezone. She asks where the safeguard actually sits.

The time-configuration reference of the `onboarding` skill places it downstream: "Onboarding does not stop. The skill that would produce a wrong answer does." In practice, time-configuration gaps such as an untested offset go on the gaps list with the affected skills named, and setup completes. The stop comes when a skill is asked to correlate a source whose bare timestamps have no declared zone. That skill is told to refuse and report the alignment gap. The risk is concrete for `root-cause-capa`, which with misaligned clocks could present a spurious correlation confidently and close an investigation on the wrong cause.